Account and team tasks have their own small set of tools in a supply chain integration found on the Claude Marketplace. The names are `switch_team`, `list_team_members`, `list_teams` and `get_account`. These four tools come with Optilogic, which connects Claude to a platform for supply chain design and decision intelligence.